Tomás coordinates a senior transportation nonprofit whose drivers sometimes note riders' medical conditions. He administers the group's Claude Team account and plans to ask Anthropic whether HIPAA covers his organization. Anthropic can't make that determination for him. Whether HIPAA applies depends on the services an organization provides and who it provides them for. An organization that is unsure, on either the Team or the Enterprise plan, should check with its legal counsel or compliance lead before client health details go into Claude. Tomás should take the question there and keep the riders' health notes out. Whatever counsel concludes, health and disability details stay out of Claude unless the organization has the HIPAA-ready version, which is available on Enterprise plans only.